Nobody on the team recognizes one of the certificate authorities (CAs) listed for your Claude Enterprise MCP tunnel. It could be an old CA that an install still serves, so that possibility is checked first. If the check explains nothing, respond to the tunnel as compromised, even when an Owner has revoked the CA. The procedure that starts with this check, and that you work through with an Owner, is "Revoke an unused certificate".